**Python walkthrough: describing each change to a Claude Tag domain entry**

The function below takes Activity Feed rule events for Claude Tag (API in beta, Claude Enterprise organizations only), already loaded as dictionaries in time order. The input is `ccr_agent_proxy_rule_created` events, recorded when a domain entry is added, and `ccr_agent_proxy_rule_updated` events, recorded when one changes.

```python
def describe(events):
    last = {}
    for event in events:
        rule = event["rule_id"]
        before = last.get(rule)
        last[rule] = event
        if before is None:
            continue
        if before.get("action") != event.get("action"):
            print(rule, before.get("action"), "->", event.get("action"))
        if before.get("hosts_truncated") or event.get("hosts_truncated"):
            print(rule, "host list was cut; comparison is unreliable")
        else:
            old = set(before.get("hosts") or [])
            new = set(event.get("hosts") or [])
            print(rule, "added", new - old, "removed", old - new)
```

The `last` dictionary is needed because both event types report the entry's state after the change. Keying it by `rule_id` pairs each event with its predecessor.

The `action` branch catches a change in how an entry behaves. If an allow entry is changed to need approval, the line ends in `allow -> require_approval`.

The truncation branch prevents a false report. When `hosts_truncated` is `true`, a long list was cut, so a host that seems to have been removed might only be unlisted.

Two situations defeat the function. An organization that uses a customer-managed encryption key, or couldn't be checked for one, gets empty `hosts` on every change, so both sets print as empty. An edit to the text of a path pattern or path prefix doesn't show in any comparison of events.